**`allowed_tools=["Bash"]` combined with a denying hook**

`allowed_tools` in the Claude Agent SDK for Python is a permission allowlist that auto-approves the listed tools. Setting `allowed_tools=["Bash"]` does not keep a `PreToolUse` hook from denying a Bash call. With a hook named `check_bash_command` that returns `"permissionDecision": "deny"` for commands containing `foo.sh`, the command `./foo.sh --help` is blocked, while `echo 'Hello from hooks example!'` still runs.

```python
options = ClaudeAgentOptions(
    allowed_tools=["Bash"],
    hooks={"PreToolUse": [HookMatcher(matcher="Bash", hooks=[check_bash_command])]},
)

async with ClaudeSDKClient(options=options) as client:
    await client.query("Run the bash command: ./foo.sh --help")  # blocked
    async for msg in client.receive_response():
        print(msg)
```